**How does Claude Code pick up `AGENTS.md`, and can I see the code?**

*I always pictured that as something buried in the core of Claude Code that nobody outside can inspect.*

It's handled by a built-in mod, a plugin whose event handlers run inside Claude Code, and the code is public. The `agents-md` mod loads `AGENTS.md` as project instructions, and you can read it in the `mods` directory of the anthropics/claude-code repository at https://github.com/anthropics/claude-code/tree/main/mods/agents-md. It's a complete plugin with its hooks module and tests. It also includes a `userConfig` option, so it's a place to see one used in a working mod.

In `/plugin`, the mod is named `cc-plugin-agents-md`. It's on in every session apart from the ones that can't read `AGENTS.md`.